**Q: Claude Code won't let me resume a running background session with `--model` set. How do I get my flags to apply?**

There are two routes when Claude Code declines to open a running background session through `claude --resume`. The first works on a copy. Add `--fork-session` to the command you ran, and Claude Code resumes a copy of the conversation instead of the running session.

The second continues the conversation itself and requires agent view to be on. Stop the session:

```bash
claude stop <id>
```

Then repeat your original `claude --resume` command, and the conversation continues with your flags applied. Choose the fork if a copy is enough, and the stop-and-repeat route if you want the original conversation.